`user_id` and `workspace_id` each show a recognizable prefix in the example response of Get Workspace Member, the beta Claude API endpoint that retrieves one member of a Workspace. The User's ID there starts with `user_`, and the Workspace's ID starts with `wrkspc_`:

```json
"user_id": "user_01WxYzAbCdEfGhJkMnPqRsTu",
"workspace_id": "wrkspc_01AbCdEfGhJkLmNpQrStUvWx"
```